Developers working with Claude Sonnet 5 or Claude Fable 5 on Claude Platform gained access to one more feature for those models on July 10, 2026. That feature is Dreams, which began supporting both of them on the same day. Dreams was labeled a research preview at the time of the change.